**Hi all! I've got two workloads on Claude Sonnet 5: a quick tagger that has to respond fast, and a nightly summarizer where cost matters most. Can both just run on the cheapest setting?**

**Answer:** They probably want different levels of the effort parameter, which trades intelligence for speed and lower token spend. Reserve `low` for short, scoped tasks and for latency-sensitive workloads that aren't intelligence-sensitive. Your tagger matches that description, provided the tagging doesn't call for much judgment. The summarizer sounds like a case for `medium`, which is good for cost-sensitive uses: it reduces token usage and gives up some intelligence to do so. Both levels sit below Claude Sonnet 5's default of `high`, so compare the results against that baseline.